**Wrong number-only answers at low or medium effort**

An application that asks Claude Opus 5.6 for a bare number, with effort set to `low` or `medium`, may occasionally get a wrong result because the model skipped steps. The remedy is a system prompt instruction to work each calculation out step by step before answering, either in the model's thinking or with a tool, even if the user wants only the number. This calculation instruction costs very few extra output tokens, and it cut errors significantly when Anthropic tested it.